A member's own data export on a Claude Team or Enterprise plan, available once an owner turns on "Allow members to export their own data", contains that member's chats and links to the artifacts they own. The contents of files the member uploaded are not included. Should the member leave the organization, they may not be able to open the artifact links.